**Briefing: Cognition and Devin**

*The company.* Cognition is a software startup based in North America and a customer of the Claude Platform. Its product is Devin, one of the first AI software engineers, which launched in early 2024. Cognition has deployed its AI engineers across enterprises including Goldman Sachs, Mercedes-Benz, and the US Army.

*The interview.* Anthropic published a customer Q&A titled "Building an autonomous AI engineer: A Q&A with Cognition." The two speakers were Scott Wu, Cognition's CEO, and Walden Yan, its co-founder and CPO. They discussed what separates autonomous agents from code-completion tools, how Claude's capabilities have shaped Devin's evolution, and what lies ahead for software engineering.

*The product idea.* Wu described Devin's purpose as getting the human to a point where they work on higher-level decisions and trade-offs and do not have to think about every small detail in the code. His example was a bug fix. Devin sends back the PR (pull request, the proposed code change), and it also sends a screen video recording of itself clicking through to confirm that the fix works.

*Growth.* Asked about accelerating enterprise usage, Yan estimated that usage of Devin was up at least 7x "since late last year." He gave two partial causes. One was new use cases such as debugging and security scanning. The other was greater long-horizon consistency, meaning steadier behavior over long tasks, which lets people run the agents for longer and trust them.